Mateo plans events and keeps bumping into his Claude usage limit. He sends the venue list, the seating chart and the guest emails for one wedding as three separate jobs, then continues in the same conversation with an unrelated corporate retreat. In Claude Cowork, where Claude works through multi-step tasks from a described outcome, two habits help him use less. Work that belongs together, like the three wedding items, should go into a single task. Work that has nothing to do with it, like the retreat, should begin in a new conversation. To keep track of how much he has used, Mateo opens **Settings > Usage**, found at claude.ai/settings/usage.